The morning-note skill, part of the Claude marketplace plugin Earnings Reviewer, drafts concise morning meeting notes for coverage stocks. The notes summarize overnight developments, trade ideas and key events. According to the plugin's listing, the skill is designed for the 7am morning meeting format, which the listing characterizes as "tight, opinionated, actionable."